# Exercise with solution: supplying what Claude sees

With the browser use tool (`browser_toolset_20260801`), Claude's view of a webpage comes from the results the application returns. It reads page text, accessibility trees, screenshots and tab state, then either issues more member calls (calls to the toolset's individual tools) or finishes with text.

**Exercise.** A turn from `claude-opus-5-6` contains `navigate`, `read_page` and `screenshot`. Write the content of each result.

**Solution.** `navigate` takes a `url` and is answered with text. A real executor, the application code operating the browser, adds a `browser_state` block here, as it does for tab-management results:

```json
[
  { "type": "text", "text": "Navigated to https://example.com/docs" },
  {
    "type": "browser_state",
    "tabs": [
      {
        "tab_id": "tab-1",
        "title": "Documentation",
        "url": "https://example.com/docs",
        "active": true
      }
    ]
  }
]
```

`read_page` is also answered with text, in which each element is followed by a bracketed reference. A later click can name `ref_1` or `ref_2` as its target:

```text
link "Docs" [ref_1]
button "Search" [ref_2]
```

`screenshot` is the odd one out. Its content is a list holding an image block of the captured viewport. In Python, where `png_base64` is your encoded capture:

```python
[
    {
        "type": "image",
        "source": {"type": "base64", "media_type": "image/png", "data": png_base64},
    }
]
```

**Follow-up.** What would a `type` call need? It takes `text` as input and is answered with a short text result such as `typed: install`.

**Discussion.** These three results together show which tab is active, which elements can be clicked and how the viewport looks. From them `claude-opus-5-6` decides whether another round is needed.